**When the reported window is smaller than the model's context window**

A Python Agent SDK session can report a context limit below the model's full context window. This happens when a lower auto-compaction window applies, because `get_context_usage()` then measures usage against that window. The limit appears as `maxTokens` in `ContextUsageResponse`, and checking `rawMaxTokens` gives the identical number. The amount of context the session currently uses is under `totalTokens`.

```python
# usage is the result of ClaudeSDKClient.get_context_usage()
remaining = usage["maxTokens"] - usage["totalTokens"]
assert usage["rawMaxTokens"] == usage["maxTokens"]
```